Requesting a privileged permission at login does not guarantee receiving it. For tokens obtained through the `ant` command-line tool, the Claude API server checks the user's role and grants a privileged OAuth scope only when that role has it. Such scopes are also missing from what `ant auth login` requests by default. Anyone calling organization-administration endpoints meets both rules, because those endpoints use the privileged scope `org:admin`.